**My workbook shows no error codes anywhere, but I don't trust it. Does the audit-xls skill look for the less visible stuff too?**

It does. Beyond error values, the formula-level checks in the audit-xls skill, part of the earnings-reviewer plugin in Anthropic's anthropics/financial-services repository, cover several quieter problems at every audit scope. Claude is directed to look for pasted-over formulas, which are cells that look like formulas but are actually hardcoded values. Circular references are checked whether intentional or accidental, along with broken cross-sheet links that point to cells that moved or were deleted. Unit and scale mismatches are on the list too, such as thousands mixed with millions or percentages stored as whole numbers. Hidden rows and tabs are also examined, because they could contain overrides or stale calculations.